# Troubleshooting: a Managed Agents agent searches the web, and `max_uses` is nowhere to be set

**What you observe.** An agent built on Claude Managed Agents runs web searches although nobody added a search tool. You look for `max_uses`, the setting that caps the number of searches in the Messages API, and find no place for it.

**Why the agent searches.** Web search is part of the Managed Agents agent toolset, and adding the toolset turns it on by default. Developers who know the Messages API expect an opt-in, because a Messages API request has web search only when its `tools` array includes a `web_search` tool.

**Why the cap is missing.** The two products expose different settings:

| Setting | Messages API | Managed Agents |
| --- | --- | --- |
| Domain lists | On the `web_search` tool | On the toolset's `web_search` entry |
| `user_location` | On the `web_search` tool | On the toolset's `web_search` entry |
| `max_uses` | On the `web_search` tool | Not available |

Managed Agents also lacks `citations` and `cache_control` for web search.

**What is probably not the cause.** The model and the platform are unlikely suspects if you run on the Claude API, Claude Platform on AWS or Claude Models on Google Cloud (Anthropic managed). Each of these offers web search on all models in both products. The gap comes from the product, so moving among those three platforms will not bring `max_uses` to Managed Agents.

**What to do.** To shape an agent's searches, put domain lists and `user_location` on the toolset's `web_search` entry. If the feature depends on `max_uses`, build it on the Messages API and set the value on the `web_search` tool.